An older project might target a Ruby release earlier than 3.3, the version that `ruby` starts by default in a Claude Managed Agents (beta) cloud sandbox. The sandbox also has 3.1 and 3.2, together with RubyGems and Bundler. Switching happens at the level of the current shell, through a per-version script that is found on `PATH` and has to be sourced. Those scripts follow the naming pattern `use-ruby-*`.